During outages, an on-call helper on `claude-opus-5-6` reads logs from six servers, often one server per reply. The developer has confirmed that each turn's tool results go back in a single user message, so formatting isn't the problem.

Claude 4 and later models make parallel tool calls, meaning several tool requests in one response, by default when a request benefits from them. Default prompting might still fall short. For that case, add this stronger block to the Messages API system prompt:

```text
<use_parallel_tool_calls>
For maximum efficiency, whenever you perform multiple independent operations, invoke all relevant tools simultaneously rather than sequentially. Prioritize calling tools in parallel whenever possible. For example, when reading 3 files, run 3 tool calls in parallel to read all 3 files into context at the same time. When running multiple read-only commands like `ls` or `list_dir`, always run all of the commands in parallel. Err on the side of maximizing parallel tool calls rather than running too many tools sequentially.
</use_parallel_tool_calls>
```

Log reads are independent and read-only, which is the kind of work the block targets. The prompt increases the likelihood of parallel calls.